A user who wants to check their own product against someone else's patent is in the potentially-accused posture. For that case, Anthropic's claude-for-legal `/claim-chart` skill (in the `litigation-legal` plugin) directs Claude to send the task to a different skill and to carry over the claim-chart format. The destination is `ip-legal:fto-triage`, whose FTO analysis runs on the same mechanics as a claim chart.